An SSH host in a third-party deployment of Claude Desktop does not always hold the exact program versions that Claude looks for. As of v19.39161.1, released 2026-12-17, Claude fell back to older copies in the administrator-filled folder. It accepted an SSH helper from the December 15, 2026 release or later, and a Claude Code build at most ten versions behind, with 2.1.347 as the oldest allowed. This fallback was a change to the managed setting `sshHostProgramsPreinstalled`.